**Worked example: undoing a half-finished Zoom provisioning run**

The partner-built Zoom plugin in the anthropics/knowledge-work-plugins GitHub repository includes a guide called "User and Meeting Creation Chain". It covers creating a Zoom user through the REST API and then scheduling a meeting for that user. One of its best practices is to implement rollback logic, meaning cleanup when a later step fails. Its example is `provisionUserWithMeetingSafe`:

```javascript
async function provisionUserWithMeetingSafe(userInfo, meetingInfo) {
  const accessToken = await getAccessToken();
  let createdUser = null;
  
  try {
    createdUser = await createUserAutoActivate(userInfo, accessToken);
    const meeting = await createMeetingForUser(createdUser.id, meetingInfo, accessToken);
    return { success: true, user: createdUser, meeting };
  } catch (error) {
    if (createdUser && error.message.includes('meeting')) {
      console.log(`Rolling back: deleting user ${createdUser.id}`);
      try {
        await deleteUser(createdUser.id, accessToken);
      } catch (deleteError) {
        console.error('Rollback failed:', deleteError.message);
      }
    }
    throw error;
  }
}

async function deleteUser(userId, accessToken) {
  await axios.delete(
    `https://api.zoom.us/v2/users/${userId}?action=delete`,
    {
      headers: { 'Authorization': `Bearer ${accessToken}` }
    }
  );
}
```

Suppose `createUserAutoActivate` succeeds and `createMeetingForUser` then throws an error whose message contains "meeting". Both rollback conditions hold: `createdUser` is set, and the word is present. The function calls `deleteUser`, which sends an HTTP DELETE request to `https://api.zoom.us/v2/users/{userId}?action=delete` with the access token in an `Authorization: Bearer` header. The original error is then rethrown.

Now suppose the deletion fails too. The `deleteUser` call sits in its own try/catch, so that second failure is only logged as "Rollback failed". The caller still receives the original provisioning error, not the deletion error.

In a third case, user creation itself fails. `createdUser` is still `null`, nothing is deleted, and the error passes straight to the caller. The `console` calls in the rollback branch fit another of the guide's practices, logging all operations to aid debugging and audit.